The outside counsel step, step 6 of the `/matter-intake` skill in the litigation-legal plugin (anthropics/claude-for-legal), captures the firm, the lead partner and the lead partner's email address. The email is used by the `/oc-status` command to draft status requests. The step also records the engagement letter status as `signed | pending | none`, along with the budget authorization amount and its approver. The skill tells Claude to flag a matter whose risk is medium or higher when no outside counsel is assigned.